The first command stops with an "already exists" error. A developer at a catering company, linking an Azure key to a Claude-based menu planner, suspects that a colleague ran it last month, and she still needs the ID that it was supposed to print.

That command creates Anthropic's service principal, its application's identity in the company's Entra tenant, for customer-managed encryption keys (CMEK) with Azure Key Vault. On a first run, the `id` field is copied from its output:

```bash
az ad sp create --id 8635ae1a-3e5d-44e8-a4ed-e0f614466f87
```

When the principal already exists, this command returns the `id` instead:

```bash
az ad sp show --id 8635ae1a-3e5d-44e8-a4ed-e0f614466f87 --query id -o tsv
```

For a visual check in the Azure portal, she can go to **Microsoft Entra ID > Enterprise applications**, clear the default application-type filter, and search for `anthropic-cmek-client-us`.